During the gap between selecting your own Amazon S3 bucket and that choice taking effect, most workspaces risk having Sealed Safety Data sent to Anthropic-managed storage. One kind of workspace on Claude Platform is treated differently: until the change applies, Anthropic keeps no more of its data than under the arrangement it is leaving. That case, in the Enterprise Frontier Safeguards beta, is a workspace that already exists, is receiving its first bucket, and is on Legacy Zero Data Retention (ZDR).